**Q: Say the lockout script crashes. What is the Claude for Manufacturing production report supposed to do then?**

The `daily-production-report` skill has a fallback. Its lockout check normally runs `pulse_compute.py` with `--safety-only` to find the machines to lock out. If that script cannot run or fails, the skill tells Claude to build both lists, the lockout list and the list of machines down or under repair, from all the records. Claude is then to write this text:

"Follow your plant's lockout procedure before anyone works on a machine. This is not a safety assessment, and a machine this report does not name is not cleared."